Ahead of the real work, a parcel-locker company's job script does two home-made checks. One decides which of two configured keys to use, and the other skips any queued item that isn't an agent session. The Python developer suspects that both are redundant.

`EnvironmentWorker.handle_item()` already covers them. In a `self_hosted` Claude Managed Agents environment, this method services one work item that has been claimed, without polling. When no key is passed to it, the worker's own `environment_key` is used first, and the `ANTHROPIC_ENVIRONMENT_KEY` variable comes only after that. A key given to the worker's constructor therefore wins over the variable when the two differ.

Filtering is built in as well. A work item that is not session work is ignored by `handle_item()` and also force-stopped, with no check needed from the caller.